Reviewing her first pull of six months of usage data, a backend developer worries that she only received part of it. Her loop for fetching further results never ran a second time.

That is the expected behavior of Get Activity Summaries (`GET /v1/organizations/analytics/summaries`), the Claude API endpoint for Claude Enterprise organizations that needs a `read:analytics` key. The response's `next_page` field is a string or null: an opaque cursor for the next page, or null when no more results remain. Currently it is always null, because the whole day series, at most 366 entries, comes back in a single page.

She already has every day in her range in the `data` array. A loop that sends a non-null `next_page` value as the `page` query parameter and stops on null is consistent with the envelope, but for now no cursor ever arrives to send.